A junior developer at a small furniture retailer has just finished a checkout test and types to Claude, "Can you review this file before I open a pull request?" The TestDino plugin is installed, so he wonders whether his casual question will start a scored report. Under the plugin's `testdino-audit` skill it should not. The skill's rule reads: "If the user asks for a generic review or audit, do a normal review in chat." Even the word "audit" alone is treated as generic. The TestDino audit flow, which fetches context from the TestDino MCP server and submits a score with a markdown report, is reserved for explicit requests for a TestDino audit of Playwright automated test code. His request names no TestDino audit, so the skill tells Claude to answer with an ordinary review in the conversation.